**Q: On the Launch Claude Tag step I picked several Slack channels and got "Couldn't add Claude to some channels. Add Claude from Slack instead." Do I have to redo the whole setup?**

There's no need to redo it. This message means Claude Tag is on, but Claude didn't join every channel you selected. Fix the gap from Slack: open each channel that Claude is missing from and run this command there.

```
/invite @Claude
```

Don't confuse it with "Couldn't turn on personal connectors in channels. Try again.", which can appear on the same step. That one means launch didn't finish, and the fix is to click **Launch Claude Tag** again.